**A tool router that forgot the job in progress**

A veterinary clinic's scheduling agent rebuilds its `tools` list for every request from keywords in the latest message. Its `compile_vaccine_reminders` tool takes six minutes, so the application answers the call at once and sends the outcome later. When the receptionist asks about parking in the meantime, the router drops that tool and the request returns a 400 error.

Async tools in the Claude API let an application send a `tool_result` with `"status": "running"` first and a late result, meaning a further result for the same `tool_use_id`, afterward. Only a call to a custom tool that the current request defines qualifies. Once a request stops defining the tool, its call can't be async.

The router should pin the tool's definition in every later request of the conversation, even after the call has ended. Mid-conversation tool changes are the way to stop Claude from calling it.